A backend developer whose company reached Sonnet 4.6 through Vertex AI wanted fewer interruptions for approvals during long refactors in Claude Desktop.

Claude Desktop v6.28899.2 (2026-11-19) added Auto mode, in which a safety check decides on actions, as a choice for Opus 4.6 and Sonnet 4.6 with Bedrock, Vertex AI, Foundry or a Claude apps gateway. The change belonged to third-party deployments. Auto mode wasn't the default on these two models, so the developer had to pick it himself in Code. In Cowork, people could pick it only where `autoModeEnabled` was `true`.

An administrator who prefers not to offer it can set `autoModeEnabled` to `false`. That setting isn't limited to Opus 4.6 and Sonnet 4.6: it ends Auto mode on every model.